**Plain-text output from Claude Code for screen reader users**

People who use a screen reader can have Claude Code render plain text, but they have to opt in. Adding `"axScreenReader": true` to settings does it, as does setting `CLAUDE_AX_SCREEN_READER=1` or starting with `claude --ax-screen-reader`. The feature is called screen reader mode and first shipped in version 2.1.208 (July 14, 2026). Spoken announcements of the permission mode, given as Shift+Tab cycles through the modes, followed in version 2.1.210 (July 14, 2026).